A solo developer on a Max plan keeps reaching her limits sooner than she expects. She has been guessing at causes and keeping notes on which habits seem expensive.

Claude Code can point to the cause directly. On a Pro, Max, Ultra, Team, or Enterprise plan, she runs this at the Claude Code prompt:

```text
/usage
```

Its breakdown recommends a change for behaviors behind 10% or more of her recent usage. Those behaviors include long context, where the full conversation is read on every request, and cache misses, where a request after a break longer than the cache lifetime reprocesses the full context.

On Pro, Max, and Ultra, the `Estimated cost` figure on that screen isn't her bill. The Session block that shows it is intended for API users.